**When is it worth giving my agent a Skill?**

Anthropic's guide "Building effective AI agents" lists four situations for using Agent Skills, which are modular capability packages an agent uses when needed:

- Domain-specific expertise, such as financial analysis, legal review or scientific research
- Standardized workflows your organization has refined
- Specialized tool integrations, including databases, APIs and internal systems
- Industry-specific best practices and compliance requirements

The guide presents Skills as an alternative to encoding all domain expertise directly in prompts, so material of these kinds can be kept in a Skill instead.